**Claude models fully managed by AWS**

When a team wants AWS itself to fully manage the Claude models it calls, and wants to build with unified governance and international data locality, Anthropic points to one particular API route. Unified governance here means applying the customer's own policies, logging, and access controls. On Anthropic's "Claude on AWS" page, this route is Claude on Amazon Bedrock.